Webhook signing secrets on Claude Platform on AWS are write-only. A developer who needs to let a principal inspect a webhook can allow the request `GET /v1/webhooks/{id}`, knowing that it yields metadata and never includes the signing secret. In an AWS IAM policy, the action that permits this metadata-only read is `GetWebhook`, in the `aws-external-anthropic` namespace.